Tool inputs, in the Claude API, are the argument values that Claude generates when it calls a user-defined tool. The application should always validate them before execution. Take a `get_weather` tool whose schema requires `location` and limits `unit` to `celsius` or `fahrenheit`: the application confirms that `location` is present and that `unit`, if supplied, holds one of those two values, and it runs the lookup only afterwards. The check applies to every call, including calls to simple tools.